# One module, two HTTP libraries: an `anthropic` Python SDK 1.x case

A module in an inventory tool builds two HTTP clients with `httpx`. One talks to a warehouse service, and the other is handed to the `anthropic` Python SDK for Claude API calls. On SDK 0.x it read:

```python
import httpx
from anthropic import Anthropic

warehouse = httpx.Client()
claude = Anthropic(http_client=httpx.Client())
```

After installing SDK 1.x, the last line raises `TypeError` at construction. SDK 1.x runs on `httpx2`, the maintained fork of `httpx`, and rejects an old-`httpx` client given as `http_client=`. The requirement to come from `httpx2` extends to the other objects passed in: `AsyncClient`, `Timeout`, `Limits`, `HTTPTransport`, `AsyncHTTPTransport` and `MockTransport`.

**The code edit.** A module that used `httpx` solely for the SDK would need a single change, `import httpx2 as httpx`. This one also calls another service, so it imports both libraries and switches only the SDK-bound object:

```python
import httpx
import httpx2
from anthropic import Anthropic

warehouse = httpx.Client()
claude = Anthropic(http_client=httpx2.Client())
```

**The manifest edit.** Both libraries end up declared, each for its own reason. `httpx` remains because the warehouse client uses it for something other than the SDK. `httpx2` is added because the module imports it directly, even though `anthropic` already installs it transitively.

```text
httpx>=0.27
httpx2>=2.0
```

The two specifiers differ on purpose. `httpx2` numbers its releases from 2.0, so `>=0.27` is never copied across from the `httpx` line. A project that wants to match what `anthropic` resolved can check `pip index versions httpx2`.